# Briefing: How a Voice-Clone and Lipsync Run Goes Wrong

The QuickDesign skill's voice-continuity reference describes a typical failed attempt to give a multi-segment Seedance 2.0 R2V (reference-to-video) video a single voice.

**What the run did.** Segment 1 was a native Seedance R2V generation, and the reference marks that step as correct. The later steps were the mistake: audio extraction, voice cloning, text-to-speech (TTS) for segments 2 and 3, two silent Seedance R2V clips, two lipsync passes, and a final concatenation.

**What went wrong with length.** The finished video drifted to 35s when the target was 45s. Lipsync's `sync_mode=cut_off` trims the silent video to match the duration of the TTS audio, so segments shrink unpredictably.

**Why the design is fragile.** Cloning, TTS, silent generation and lipsync each require a separate API call, and the reference points out that one transient failure halts the entire pipeline. Seedance R2V's `audio_urls` input, which the QuickDesign CLI exposes as `--reference-audio`, is a single parameter on a single call.

**What the recommended route gives at assembly.** When later segments are generated with segment 1's audio as their voice reference, each one is a fresh Seedance R2V output. They share codec, resolution and audio parameters, so `quickdesign video concat` or `ffmpeg -c copy` can join them.

**The standing instruction to Claude.** A user who mentions "same voice", "voice continuity" or "use this audio as reference" should get `--reference-audio` rather than TTS. The clone, TTS and lipsync chain is kept for users who explicitly ask for a scripted voice, for example a custom voice dubbed over Seedance video.